**How a request proves identity and names its workspace on Google Cloud**

Identity and workspace reach Claude Models on Google Cloud (Anthropic managed) by two different routes. The caller's identity comes as a Google access token in the `Authorization` header, using the Bearer scheme. The workspace ID is written into the request URL itself, after `workspaces/`. Because those two places already cover both jobs, leave the API key header `x-api-key` and the workspace header `anthropic-workspace-id` off the request.